The government/public sector overlay is a list of sector regimes in the launch-review skill of Anthropic's product-legal plugin (claude-for-legal repository). When a launch involves that sector, Claude is told to surface FedRAMP (Low / Moderate / High), FAR / DFARS, CMMC where applicable, state-level equivalents such as StateRAMP, CJIS for law-enforcement data, IRS Publication 1075 for tax data, and state procurement rules.